**Which link installs Claude Code in Cursor?**

*Someone sent me a link starting with `vscode:` for the Claude Code extension, but Cursor is my editor. Is there a version of it for me?*

There is. The link you were sent is the one for VS Code, and Cursor has its own:

```
cursor:extension/anthropic.claude-code
```

Open it, then click **Install** on the page that comes up. The part after the colon, `extension/anthropic.claude-code`, is the same in both links, and only the prefix differs. Once the Claude Code extension is installed in Cursor, open Claude Code and sign in to begin your first conversation.